The `ToParam()` method of a response message in the Anthropic Go SDK produces an entry for a `[]anthropic.MessageParam` history. Multi-turn conversations with the Claude API use it, and so do tool-calling loops. The order is the same in both: append the converted response, append the next user message, then send the full slice again.

```go
messages = append(messages, message.ToParam())
messages = append(messages, anthropic.NewUserMessage(
	anthropic.NewTextBlock("My full name is John Doe"),
))

message, err = client.Messages.New(context.TODO(), anthropic.MessageNewParams{
	Model:     anthropic.ModelClaudeOpus5_6,
	Messages:  messages,
	MaxTokens: 1024,
})
```